**I had Claude redo a table in Claude Science, but the link I sent my PI last week still shows the old numbers. I thought shared links stayed live?**

They don't update by themselves. A link to a single Claude Science result, such as a figure, table, or protein structure, shows a copy of the version you shared. To update that copy, open the newer version of the result in your chat on a computer and select **Share** again. The button may read **Shared** instead.

Take extra care when the result is a notebook. A shared notebook file includes its code, so look through it for keys and passwords before you share it, and do the same check before sharing a newer version.